The Video SDK Linux 5-Minute Preflight Runbook, found in the Zoom plugin of Anthropic's knowledge-work-plugins repository, sets out the lifecycle order of a Zoom Video SDK session under "Confirm Lifecycle Order":

1. Initialize the SDK client/context and register event listeners.
2. Generate or fetch the session token from the backend.
3. Join the session and establish media streams.
4. Handle participant, media and control events during the active session.